**True or false: five statements about Security posture attestations, with reasons**

On the Security posture page in claude.ai, a person attests to how the organization stands on a security control. Anthropic stores the attestation's fields (structured data such as its value and the attesting account) and its comment (the written answer saved with it).

**1. Every attestation includes a copy of the control's current value.**
False. Only in some cases do the fields hold such a copy, for an automatic or information-only control, and it is taken when the person attested.

**2. Attesting again always overwrites the earlier comment.**
False. If the save goes through, the fields are replaced, while the comment may be kept, replaced, or deleted. The save can also be refused. The page usually refuses when the control has a hidden comment, meaning one saved before settings that block comments applied, in order to protect it.

**3. A comment outlives the account that wrote it.**
True. Deleting the attesting person's account removes that account from the fields; the other fields and the comment are kept. A separate record of who attested, which the Activity Feed can hold, is not deleted either.

**4. Zero data retention (ZDR) for Claude Code keeps attestation comments from being stored.**
False. Under ZDR for Claude Code, both the fields and the comment are stored.

**5. An attestation can be older than the organization's custom conversation retention period.**
True. When that period passes, Anthropic keeps the fields and the comment.